Two chores repeat on every step of a desktop agent: decoding the action that Claude asked for, and assembling the result to send back. In TypeScript and Python, the Claude API SDK has a helper that takes on both, which makes it the recommended entry point for computer use in those languages. That helper is the computer toolset class. Note that it is a beta feature of the SDKs.